Five minutes is the lifetime that the Claude Academy course "Claude with Google Cloud's Vertex AI" gives for content that Claude has cached. A developer whose app resends the same tool schemas, system prompt or message history gets cheaper and faster follow-up requests from that stored work, provided the content is identical. The 5-minute figure describes the cache used by prompt caching, the feature that lets repeated content skip processing.